# Decision guide: pin the inference geography or leave it unset?

Claude Managed Agents lets an agent (the stored configuration that sessions run) fix which geography serves its model requests. The setting is `inference_geo`, placed inside the `model` object. It has no top-level form here, even though the Messages API takes it as a top-level parameter.

**Leave it unset when the agent should follow the workspace.** With no pin, every model request uses the workspace's default inference geo as it stands when that request is served. The geography is resolved per request, so a change to the workspace default reaches later requests.

**Pin it on the agent when its sessions should use a fixed value.**

```json
{"id": "claude-opus-5-6", "inference_geo": "global"}
```

A pin brings a dependency on the workspace allowlist, `allowed_inference_geos`. Should that list shrink and exclude the pinned value, the agent stops yielding new sessions and its running sessions decline further turns. No exception exists for pins that were set earlier, because workspaces rely on pins for compliance.

**Use a `model` override when only one session differs.** An override given at session creation can set a pin or clear it for that session. The decision has to be made at that moment, since the pin cannot change once the session exists.

**Decide for the whole group in multiagent setups.** Where a coordinator agent works with a roster of member agents, the choice is shared. Either the coordinator and all members carry an identical `inference_geo` value, or none of them carries one.